**Two Gmail hosts on the firewall allowlist**

Priya runs the network at an architecture practice where outbound traffic is blocked unless a host is approved. She approved `gmailmcp.googleapis.com` when the firm connected Claude Desktop, on third-party inference, to Google's Gmail MCP server. Now the architects want Claude to open drawings that clients send by email, and she is checking whether her rules are enough.

They are one host short. Opening attachments requires outbound HTTPS access from each device to both of these:

- `gmailmcp.googleapis.com`, the Gmail MCP server's own host
- `gmail.googleapis.com`, where Claude Desktop reads the attachment

Priya adds the second host for the devices. The feature also depends on a `managedMcpServers` entry for the Gmail server, Claude Desktop 19.56994.0 or later, and the Gmail API enabled in the Google Cloud project. Each attachment can be up to 12 MB.